# Migration plan: moving routes to a second MCP tunnel on Docker Compose

**Trigger.** The tunnel client of our Claude Enterprise MCP tunnel logged `exceeds limit 100`, which refers to the route limit. The options were to remove routes, move some to another tunnel, or ask the Anthropic account team about the limit. All of our routes are in use, so we will move some to a second tunnel, deployed with Docker Compose.

**Risk 1: the two config files disagree.** Each name under `servers` in `config/tunnel-client.yaml` needs a route in `config/mcp-proxy.yaml`. If a name has none, the proxy logs `no route for host`, and the fix is to add the missing route and apply the change. We will compare both files on both installs after the move.

**Risk 2: values copied from the first tunnel.** The new deployment directory starts as a copy, so old values may survive. The symptoms are these:

| Log | Message | Possible cause | Action |
| --- | --- | --- | --- |
| Tunnel client | `invalid credential` | The tunnel ID differs from the tunnel's page | Correct the wrong ID |
| Tunnel client | `invalid credential` | The connect token belongs to the first tunnel | Replace the connect token |
| Proxy | `refused inner TLS handshake` | `tunnel_domain` in the line differs from the tunnel's page | Correct the wrong tunnel domain or ID |

An Owner opens the tunnel's page from **Organization settings > Tunnels** in claude.ai.

**Constraint.** A copied connect token is listed on the first tunnel's page. It may be revoked only if no install there uses it, and ours does, so it stays.